`whiteboard_collaborator:read:admin` and `whiteboard_collaborator:write:admin` are the two classic Zoom OAuth scopes for whiteboard collaborators in the reference file of the partner-built Zoom plugin for Claude. Both carry the `:admin` suffix, and the file shows no non-admin version of either. The read scope covers Get collaborators of a whiteboard. The write scope covers three APIs: updating whiteboard collaborators, sharing a whiteboard to new users or team chat channels, and removing the collaborator from a whiteboard.